The suffixes `:rawPredict` and `:streamRawPredict` mark the two kinds of HTTP request to Claude Models on Google Cloud (Google managed), the Claude offering that Google operates inside Google Cloud's Agent Platform. Each request goes to an Agent Platform endpoint URL. When that URL ends in `:rawPredict`, the call is a regular, non-streaming request. When it ends in `:streamRawPredict`, the call is a streaming request. A developer who builds URLs by hand for cURL therefore picks the suffix according to whether the request streams.